**When a saved summary can't serve as a baseline**

A load-test summary from a run that stopped early is not usable as a reference, and neither is a file holding something other than a summary. The MCP Inspector checks this up front, since it reads the reference file before it connects to anything. The wrapping is not a problem: both the bare summary that mcpdo or a piped run outputs and the CLI's `{ "result": … }` envelope are accepted. An unusable `--load-baseline` file ends the run with exit `1` and `load_baseline_invalid`.